**Validating a local marketplace directory as a ZIP file**

A local copy of a plugin marketplace can be checked by a Claude Enterprise organization as a `.zip` of up to 32 MB that uses no compression method besides STORE or DEFLATE. A single enclosing folder, as a Git host's download produces, is fine, and so are root-level contents. The upload is `multipart/form-data` whose sole field is a named file part called `archive`. From Python, open the file in binary mode and hand it to the Plugins API's `validate_archive`:

```python
client = anthropic.Anthropic()

with open("marketplace.zip", "rb") as archive:
    report = client.organization.plugin_marketplaces.validate_archive(archive=archive)

print(f"valid: {str(report.valid).lower()}")
```